**Worked example: a multi-select question in the Claude Agent SDK**

A developer builds an agent that analyzes a codebase and restricts it with a `tools` array of `Read`, `Glob` and `Grep`. `AskUserQuestion`, the tool that Claude uses for clarifying questions, is available by default, but a restricted list must include it or Claude cannot ask. The developer therefore sets the array to `["Read", "Glob", "Grep", "AskUserQuestion"]`.

During a run, the `canUseTool` callback (`can_use_tool` in Python) receives this input:

```json
{
  "questions": [
    {
      "question": "Which sections should I include?",
      "header": "Sections",
      "options": [
        { "label": "Introduction", "description": "Opening context" },
        { "label": "Conclusion", "description": "Final summary" }
      ],
      "multiSelect": true
    }
  ]
}
```

The header "Sections" has 8 characters, within the 12-character maximum for that short label. The two choices are the fewest that a question offers, as `options` is an array of 2 to 4 entries. Each has a `label` and a `description`. The optional `preview` field, which an option can carry in TypeScript, is absent here.

The user selects both options. A multi-select answer has two accepted forms. One is an array of labels, shown here in Python:

```python
answers = {
    "Which sections should I include?": ["Introduction", "Conclusion"],
}
```

The other joins the labels with `", "` into one string, shown here in TypeScript:

```typescript
const answers = {
  "Which sections should I include?": "Introduction, Conclusion"
};
```

The callback returns either form in an allow result, alongside the original `questions` array.